Eleven days is the global median attacker dwell time, meaning how long an intruder stays in a victim's environment, as cited in a Claude customer case study. Against that industry figure, the document reports agentic investigations that took 6 minutes on average. The investigations were run by eSentire, a provider of managed detection and response, using Claude within its Atlas platform.